**How it works** is the second screen of the approval page for Linked billing, in beta on the Claude API. It tells the person that their organization pays for this usage at its own rates, and they click **Continue**. Before it comes **Select an organization**. After it come **Set a monthly spend limit** and a last screen, where the person reviews what the app can do, including the cap, and clicks **Link and authorize**. Each of these screens shows the developer's app name and has a **Cancel** button.